Remote Control connects claude.ai to a Claude Code session running on your machine. A Claude Code project uses it to run a thread, the session for one task, on your computer when you let Claude do so. Otherwise every thread is a cloud session. In both cases Claude starts and tracks the thread instead of you. Projects are in public beta on Pro, Max, Ultra, Team, and Enterprise plans.